# Runbook: Moving a Claude Fable 5 Workload to Another Cloud (TypeScript)

Use these steps when a service that calls Claude Fable 5 changes platforms.

**1. Decide whether to change the model too.** Claude Fable 5, released June 9, 2026, has the status "Active (legacy)". It remains available, with retirement no sooner than June 9, 2027. Since Claude Fable 5.2 is the current Fable model and Anthropic advises considering a migration, a platform move is a convenient moment to evaluate it.

**2. Look up the destination's model ID.** Five platforms use the plain ID, and the two Amazon Bedrock options add prefixes. The keys below are the application's own labels.

```typescript
const FABLE_5_ID = {
  claudeApi: "claude-fable-5",
  foundry: "claude-fable-5",
  claudePlatformOnAws: "claude-fable-5",
  googleCloudGoogleManaged: "claude-fable-5",
  googleCloudAnthropicManaged: "claude-fable-5",
  bedrock: "anthropic.claude-fable-5",
  bedrockRuntime: "global.anthropic.claude-fable-5",
};
```

**3. Keep the AWS options apart.** Claude Platform on AWS takes `claude-fable-5` with no prefix. Amazon Bedrock needs `anthropic.`, and Amazon Bedrock (bedrock-runtime) needs `global.anthropic.`.

**4. Review thinking settings.** Claude Fable 5 runs adaptive thinking at all times: the model chooses how much to think, and the effort parameter steers that choice. Extended thinking, the manual mode set with `budget_tokens`, belongs to earlier models, so any such setting left in shared configuration comes from one of them. The `high` default effort is the Claude API's default for Claude Fable 5.

**5. Record the date.** Put June 9, 2027 in the service's calendar as the earliest day that Claude Fable 5 could be retired.